**Bug or not? A response arrived with a `wait` call and no `text` block, so my progress panel stayed blank.**

That isn't necessarily a bug in your parser. Async tools on the Messages API let your application answer a slow call with `status: "running"` and deliver the outcome later, and Claude calls the wait tool when it has nothing else to do or say until a result arrives. Whatever Claude writes before that `wait` call doesn't always reach you as a `text` block. Code that reads these responses therefore shouldn't require one. The wait call is still there to handle: the response has a `stop_reason` of `tool_use` and a block like this one.

```json
{ "type": "tool_use", "id": "toolu_02", "name": "wait", "input": { "timeout_seconds": 120 } }
```